**The no-connector path in report-builder**

The no-connector path of the report-builder skill, part of Anthropic's Small Business plugin, covers reports built with no tool connected, such as one made from an uploaded sales CSV. According to the skill's reference, this path produces exactly the same shape of report spec, the saved definition of a report. Nothing about the report is degraded except where the data itself is missing.